**Can my harness fire off a tool-change system message the instant an event arrives, whatever state the transcript is in?**

No, queue it until the position is legal. In the Claude API, a `role: "system"` message carrying a `tool_addition` or `tool_removal` block (beta `mid-conversation-tool-changes-2026-07-01`) must follow a user message, and the turn holding `tool_result` blocks qualifies. One case trips people up: directly after a paused assistant turn that ends in a server-tool result, a text-only system message is accepted, but a tool change is rejected with a 400. Resume that turn first, then send the announcement after the next user message. These blocks are how integrations change tools without invalidating earlier reasoning on preserved-thinking models such as Claude Fable 5.2.